**`ToolError`: choosing what Claude reads about a desktop failure**

`ToolError` carries a message that you write. In a driver for the beta computer toolset, catch exceptions inside each tool method and raise `ToolError` in Python, or throw it in TypeScript. The reason is that the Claude SDK passes a computer tool's error text to Claude without hiding local paths. Text returned by a successful tool gets the same treatment. Both kinds of text are cut at 4,096 characters before Claude reads them.